The check `response.stop_reason == "tool_use" and tool_results` in Claude API Python SDK code covers two situations. One is a mixed turn, where a server tool call waits beside a call to your client tool. The other is a turn containing client `tool_use` blocks alone. Both continue identically, by returning the `tool_result` blocks collected in `tool_results`.

```python
if response.stop_reason == "tool_use" and tool_results:
    continuation = client.messages.create(
        model="claude-opus-5-6",
        max_tokens=4096,
        tools=tools,
        messages=[
            *messages,
            {"role": "assistant", "content": response.content},
            {"role": "user", "content": tool_results},
        ],
    )
```